Session `status` in Claude Managed Agents (beta) is an aggregate over all agent activity, where each agent works in its own thread. A single `running` thread is enough to make the whole session `running`. A workflow run that is still running can also hold the session at `running`, even while none of its threads is working. The session is `idle` when no thread is working and a thread waits on your client.